Every page that a skill in the Claude for Manufacturing plugin produces is meant to read as part of the same product, whichever skill built it. To get that consistency, the plugin keeps one visual system for all its skills and forbids per-skill palettes. A skill is told to consult that system before it builds an HTML artifact. The system is called the house look, and it is written down in `plugins/claude-for-manufacturing/shared/artifact-style.md` in Anthropic's repository anthropics/claude-plugins-official.